**The agent needs three hosts, the key is for one**

An agent may have to reach three hosts while its inventory service key is meant for just one of them. Claude Managed Agents (beta) handles these as two lists. The three hosts go on the cloud environment, with `networking.type` set to `limited`. The single host goes on the key, stored as an environment variable credential in a vault, whose `networking` is also `limited`. To keep that key in request headers and nowhere else, use the credential's `injection_location`.